A car-rental chain's support tool has called `claude-sonnet-4-6` for a while. Its maintainer wants to hand refund investigations to an autonomous agent and wonders whether the move forces a model change.

It does not, because `claude-sonnet-4-6` is one of the models supported by Claude Managed Agents (beta). The full set of supported IDs is:

- **Fable:** `claude-fable-5-2`, `claude-fable-5-1`, `claude-fable-5`
- **Mythos:** `claude-mythos-5-2`, `claude-mythos-5-1`, `claude-mythos-5`, `claude-mythos-preview`
- **Opus:** `claude-opus-5-6`, `claude-opus-5-5`, `claude-opus-5`, `claude-opus-4-8`, `claude-opus-4-7`, `claude-opus-4-6`, `claude-opus-4-5-20251101`
- **Sonnet:** `claude-sonnet-5-6`, `claude-sonnet-5-5`, `claude-sonnet-5`, `claude-sonnet-4-6`
- **Haiku:** `claude-haiku-5-5`, `claude-haiku-4-5-20251001`

The model is part of the agent definition. In the Python SDK, the maintainer passes the chosen ID as the `model` argument of `client.beta.agents.create`. Two of the IDs, `claude-haiku-4-5-20251001` and `claude-opus-4-5-20251101`, carry a date suffix.